**I heard Orange, the manga startup, went from about five books a month to fifty after adopting Claude. Is that really the number?**

Yes. According to Anthropic's case study, Orange raised its delivery capacity from 5 books per month to 50 books per month with Claude, which is a 10x improvement. Delivery capacity in this case is the number of manga books Orange can turn out each month, and Orange's product is digital manga translated into English for a global audience. The case study lists this tenfold gain separately from its 5-7x efficiency improvement over existing processes, so the two figures measure different things.